`marketplace_app:read:admin` is the account-level read scope for Zoom marketplace apps, described as "View marketplace app information for the account". In the classic OAuth scope reference of the Zoom plugin in anthropics/knowledge-work-plugins, it covers the five APIs of `marketplace_app:read`: getting app information, getting a user's app requests, validating a manifest, exporting a manifest and getting webhook logs. It adds two more, List apps and Get an app's user requests.